No export is needed to monitor and analyze an interview study while it is still in the field. Claude can look at completion and trust scores, open a single participant's transcript, run a search over every conversation in the study, and produce aggregate analysis. These abilities come from the Perspective AI connector, which Claude uses to run customer research as AI-moderated conversations.